**Q: One of my servers in `/mcp` says `cached 2h ago · connects on first use · 5 tools`. Do I have to do something before Claude can use it?**

Nothing is required. The `cached` status means Claude Code loaded that MCP server's tool list from its discovery cache, a copy saved in a previous session. The tools are available from your first message, and as the status says, the connection happens on first use.

You can see this status on a remote HTTP or SSE server that you've used before. It shows up in `/mcp`, including the server's menu there, and in the `/plugin` manager. Both the cache and the status require Claude Code v2.1.221 or later, and since v2.1.238 the cache is off by default unless a gradual rollout has enabled it for your account.